**Provisioning scripts that trip over each other**

Bjørn operates Claude Code's self-hosted runners. His script for bringing up a new runner writes to one shared temporary file, and since an update several copies run at once and overwrite each other.

The script is a `spawn-runner` hook. Claude Code 2.1.330 (November 20, 2026) changed these hooks to start while earlier ones are still running, up to `--hook-concurrency` per orchestrator, which is 4 by default. A hook that can't run beside another needs the value set to 1:

```
--hook-concurrency 1
```

Bjørn has a second annoyance: when his checkout hook hits a failure that no machine could fix, trying other runners wastes time. The same release made self-hosted runners stop a session's start at once, without trying other runners, when a checkout hook exits with status 108. His hook can end those cases with `exit 108`.